The bot for an esports tournament league runs a hand-written keyword filter that guesses which of its 35 tools to send to Claude with each message. The filter breaks whenever a new game title brings more tools.

Claude Platform's tool search tool replaces that filter. The app marks tool definitions with `defer_loading: true`, and Claude searches the catalog and loads only the tools a request needs. One of these conditions is enough reason to adopt it:

- 10 or more tools are available.
- The definitions consume more than 10k tokens.
- Selection accuracy drops as tools are added.
- The app aggregates multiple MCP servers (200+ tools).
- The tool library grows over time.

The league bot meets the first and the last. Its developer adds the search tool to `tools` and leaves that entry non-deferred:

```json
{
  "type": "tool_search_tool_regex_20251119",
  "name": "tool_search_tool_regex"
}
```